**Which models does the scvi-tools skill in Anthropic's Bio-Research plugin cover?**

Eight of them: scVI, scANVI, totalVI, PeakVI, MultiVI, DestVI, veloVI and sysVI. The scvi-tools skill is the Bio-Research plugin's deep learning toolkit for single-cell omics, and these models are used for integration, batch correction, label transfer and multi-modal analysis. It is one of five analysis skills in the plugin, which is published in the anthropics/knowledge-work-plugins repository on GitHub for life science researchers working with Claude.